**Q: I'm new to this. Once Linear is connected to Claude Code, what do I actually type to get a productivity report?**

The Claude Code ROI guide in `anthropics/claude-code-monitoring-guide` uses a single `claude -p` prompt. It tells Claude to analyze team velocity through the Linear MCP, combine that with Claude Code metrics embedded as JSON, and produce a comprehensive productivity report with visualizations. The guide's simplified example is:

```bash
claude -p "Using the Linear MCP, analyze our team's velocity for the last sprint and combine with these Claude Code metrics:

{
  \"claude_code_sessions\": 42,
  \"total_cost\": 103.45,
  \"avg_session_duration\": \"28.5 minutes\",
  \"tool_acceptance_rates\": {\"Edit\": 0.81, \"MultiEdit\": 0.92}
}

Generate a comprehensive productivity report with visualizations."
```

The JSON carries session count, total cost, average session duration and tool acceptance rates. The numbers shown are the guide's example values.